Who tidies up after a dynamic workflow has processed hundreds of documents across many threads? In Claude Managed Agents (beta) the server does. A thread may move to status `terminated`, meaning archived, the moment it delivers its result or the run is done with it, and none outlasts the run that owns it. A client therefore leaves these threads alone. If it tries to archive one while the run remains open, and the server hasn't archived that thread first, the request is rejected with HTTP 400 and `error.details.error_code` set to `"workflow_run_open"`.